**Identifying synced plugins in telemetry**

For a plugin synced from claude.ai, Claude Code's telemetry reflects two details: the marketplace that the plugin really belongs to, and whether an admin installed it. The real marketplace is reflected in `plugin_id_hash`, while admin-installed plugins carry `admin-install` in `enabled_via`. Claude Code 2.1.246 made this change to its OpenTelemetry plugin events.